**Q: It feels more honest to tell reviewers "it's a toss-up" than to crown a winner by a hair. Does the manufacturing plugin's trade-study guidance agree?**

Yes, when the gap is inside the noise. The trade-study-report skill in the Claude for Manufacturing plugin says that a ranked table with two rows differing inside their own noise floor is "technically ordered and practically meaningless." The noise floor here is the precision limit of the scores: a difference in weighted totals smaller than the inputs can justify. One row still sits above the other, but the order carries no information. The skill says that presenting such a table as a clean win is worse than saying it's a toss-up.